# Choosing how Claude Desktop authenticates to a bootstrap server

Claude Desktop can fetch its configuration from a bootstrap server, an HTTPS endpoint that your organization hosts at `bootstrapUrl`. There are three authentication modes, and a few questions separate them.

**Should one sign-in cover both configuration and inference?** Choose device-code mode, where the bootstrap server acts as the authorization server. MDM carries only `bootstrapUrl`; the app finds your endpoints through RFC 8414 discovery and runs an RFC 8628 device-code grant. The bearer token is reused for inference under two conditions: `inferenceGatewayBaseUrl` has the same origin as `bootstrapUrl`, and `inferenceCredentialKind` is `interactive`.

**Do users already sign in through an OIDC provider such as Microsoft Entra ID or Okta?** Choose the separate identity provider (PKCE) mode, with `bootstrapUrl` and `bootstrapOidc`. Plan inference authentication on its own, because it does not follow from the bootstrap sign-in. It is determined by what the response provisions, whether gateway SSO, Amazon Bedrock, Microsoft Foundry, Google Cloud's Agent Platform, Claude Platform on AWS, or Claude Models on Google Cloud (Anthropic managed).

**Is the caller a device or service account?** Choose request headers. Set `bootstrapHeaders`, a JSON object of headers sent with every bootstrap fetch, or `bootstrapHeadersHelper`, the absolute path of an executable that prints such an object on stdout, or both. This mode replaces putting `user:password@` in `bootstrapUrl`, which the app refuses. With either key present and `bootstrapOidc` absent, the headers count as sufficient authentication and no sign-in prompt precedes the fetch.

Request headers come with some fixed behavior:

- The bearer token of a signed-in user overrides any `Authorization` header you configured.
- Both keys come only from device management or the local configuration file. The bootstrap response cannot supply them.
- The diagnostic report masks header values.
- Origin pinning applies exactly as in device-code mode.